**Counting toward the marketplace plugin cap**

*To see how much room we have left, I list a marketplace's plugins through the API and subtract from the maximum. Is that accurate, and is the maximum fixed?*

It can overstate your headroom. A single Claude Enterprise plugin marketplace holds up to 1,000 plugins, and that count includes plugins that the Plugins API does not list. The results of `GET /v1/organizations/plugins` filtered by a marketplace may therefore add up to fewer than the number counted against the cap. The limit applies per marketplace and is one of the API's upload requirements. An upload refused for breaking it returns `400` with no `error_code` and stores nothing. The figure isn't immovable: Anthropic can raise it.